**`incomplete_content` stays out of the next request**

`incomplete_content` exists to inform the client, and resuming doesn't depend on it. In Resumable Messages, a Claude API beta that lets a request pause, this list shows the block that was unfinished at the stop, as an item with a type such as `incomplete_text`. A client can ignore the field entirely when it resumes the turn. The one prohibition concerns the request body: its items must not be sent back in `messages`.